**Two MCP servers, one tunnel. How does the proxy tell them apart?**

By subdomain. In `config/mcp-proxy.yaml` for MCP tunnels on Claude Platform (research preview), two fields cooperate. The proxy removes the `tunnel_domain` suffix from the incoming hostname, then uses the subdomain that's left as a key into `routes`. Because that stripping depends on it, `tunnel_domain` is required.

```yaml
tunnel_domain: abcd1234.tunnel.anthropic.com
routes:
  echo: http://hello-mcp:9000
  tickets: http://tickets-mcp:9000
```

A request for `echo.abcd1234.tunnel.anthropic.com` matches `echo` and goes to the sample server. One for `tickets.abcd1234.tunnel.anthropic.com` matches `tickets`, a placeholder here for your own server. `routes` must be a flat map from subdomain to upstream URL, so don't write it as a YAML list.